# Retention clocks: how long stateful Claude API features keep data

Some Claude API features work only by holding state, and each one releases that state on its own schedule. The four features below fall outside zero data retention (ZDR), in both its Legacy form and the beta Enterprise Frontier Safeguards form (EFS ZDR), apart from one noted exception. All four also fall outside HIPAA readiness.

| Feature | What is held | When it goes away |
| :-- | :-- | :-- |
| Message threads (`thread` on `/v1/messages`) | Conversation, system prompt and tools | No more than 1 hour after the thread's last use |
| Code execution tool (`code_execution`) | Container data | After up to 30 days |
| Claude Managed Agents | Session transcripts | When you delete them |
| User profiles (`/v1/user_profiles`) | Metadata about your end customers | When you delete the profile |

Threads have the shortest clock. Their contents stay in memory, encrypted under a server-managed key, and never reach durable storage. Adopting threads does not affect your use of other ZDR-eligible features.

Managed Agents sessions persist because they are stateful resources. The exception mentioned above is self-hosted Managed Agents, which is eligible under Legacy ZDR. Under EFS ZDR, or with Anthropic Human Review off, Anthropic's service runs sessions only in some workspaces.

User profiles hold no prompts or outputs, and standard retention policy governs them. A HIPAA-enabled organization may create profiles, provided that the profile data contains no protected health information (PHI).

One more clock applies whatever arrangement is in place. Anthropic may retain data where the law requires it or where its automated trust and safety systems flag it. The inputs and outputs of a flagged chat or session may be kept for up to 2 years.